An organization that wants to spare each employee from authenticating every Claude connector one by one can have an admin handle authorization centrally. The admin authorizes the connector once on behalf of the whole organization, and people on the team receive that access automatically on their first login. Claude calls this authorization and authentication model Enterprise-managed auth, and Team and Enterprise plans can use it.